**Learn with Coursera can give me more than full courses, right? I think I heard it does roleplay too.**

That's correct. The Learn with Coursera plugin, listed in the Claude plugin marketplace, delivers one of four kinds of resource from Coursera's catalog: a structured course, a hands-on project, a short video, or a live roleplay session. It chooses after asking three diagnostic questions, and one of them is about your preferred learning format, alongside your topic and your current skill level. Keep in mind that searching the catalog and delivering any of these four resource types requires the Coursera connector to be enabled.